The cold-start-interview skill in Anthropic's regulatory-legal plugin (anthropics/claude-for-legal) describes its safeguards for non-lawyers, namely research framing and pauses before legally consequential steps, with the words "This isn't a disclaimer." It presents them as the plugin knowing the difference between its strengths, which are research, organization and structure, and licensed legal judgment about the user's specific situation, which a tool can't give. The skill argues that a few hours of a lawyer's time at the right moment usually costs less than the mistake.